**Q: My pull request has a label `claude-pr-steward-watching`, so I figured it was all ready for `/steward` in Claude Code. But the watch refuses to start. What's going on?**

The label is what blocks it. `claude-pr-steward-watching` is a PR Steward label, and a Claude Code watch doesn't start on a pull request that carries one. The watch is the ongoing work that Claude does on a pull request from your own session, after `/ship`'s review or when you type `/steward`.

To take over the pull request, stop PR Steward and pull the branch. Then type `/steward` to start the watch with no second review, or `/ship` if the message said to run `/ship` again. Include any base branch that you named before.